Late on a Thursday, a cloud engineer at a game studio watches her apply fail while she brings the studio's Slack workspace, where Claude runs, under Terraform. She needs to know whether half the changes went through and how to get past the error.

The Anthropic Terraform provider documents this case for `anthropic_beta_claude_tag_slack_workspace`. Terraform tries to clear stored settings that `settings` leaves out, and the API does not always allow it. It can refuse to clear `guest_policy`, which governs what Claude does while a Slack guest is in a channel. It refuses to clear an `environment_id`, the environment Claude's sessions run in, when that value names a restricted runner pool.

After such a refusal, the apply fails and changes nothing, so there is no partial state to untangle. Her fix is to add the stored value to `settings` and apply again.